Limiting an Anthropic workspace to particular inference geos, or opening it to all of them, is done in Terraform with a list of strings. A list of specific geos restricts the workspace to those; the API's "unrestricted" value, which allows every geo and applies by default, is written as `["unrestricted"]`. This list is `data_residency.allowed_inference_geos` on the `anthropic_workspace` resource of the Anthropic Terraform provider. Deleting it from the configuration later leaves whatever value the workspace currently has.